teable-app-builder is part of the Teable plugin for Claude. It is for building, changing, running and publishing a Teable app from the user's own machine. A Teable app here means an App Builder app, which is Next.js on Teable data. The work is done with the `teable` command-line interface (CLI) instead of the in-app chat.